An insurance broker's quote tool has Claude Sonnet 5.5 extract vehicle details into JSON that matches a fixed schema. The team wants to try Claude Sonnet 5.6 on this workload and wonders whether the change might already have happened on its own.

It hasn't. With structured outputs, the Claude API feature that holds a response to a JSON schema, the move from a Claude 5.5 or earlier model to a later one happens only when the request names the later model. There are two places to name it: the `model` parameter, or an entry in `fallbacks`, the list used for server-side fallback. To switch the quote tool, the developer changes `model` from `claude-sonnet-5-5` to `claude-sonnet-5-6`. The same rule covers Claude Mythos Preview and every model numbered 5.5 or lower.